`wordpress-blog-traffic-lead-capture` is a skill in the WordPress Lead Generation & CRO - Automations.app plugin on the Claude marketplace. It converts WordPress blog traffic into relevant opt-ins using a URL-specific lead magnet, an inline signup form, a contextual call to action or an exit-intent popup. A lead magnet is an offer given in return for signing up. The skill also compares offers and placements.